**How to package a finished skill with `package_skill.py`**

The skill-creator guide is a reference document in the plugin-dev plugin of the anthropics/claude-plugins-official repository, stored in the skill-development skill as `references/skill-creator-original.md`. It describes skills as modular, self-contained packages that extend Claude with specialized knowledge, workflows and tools. Each skill is a folder holding a required SKILL.md file and optional bundled resources in `scripts/`, `references/` and `assets/`. Step 5 of the guide's creation process, "Packaging a Skill", turns that folder into something to hand over: when the skill is ready, it should be packaged as a distributable zip file and shared with the user.

1. Finish editing SKILL.md and the bundled resources.

2. Run the packaging script, giving it the path of the skill folder:

```bash
scripts/package_skill.py <path/to/skill-folder>
```

3. To choose an output directory, add it as a second argument. This argument is optional. The guide's example uses `./dist`:

```bash
scripts/package_skill.py <path/to/skill-folder> ./dist
```

4. Collect the archive. The script validates the skill first, and when validation passes it writes a zip file that takes its name from the skill. The guide gives `my-skill.zip` as an example. All of the skill's files go into the archive, and the proper directory structure is preserved for distribution.

5. Share the zip file with the user, which is the purpose the guide gives for this step.